Tired of approval prompts, a web developer writes a Claude Code plugin that turns permission verdicts into allows. His company sets permission policy in managed settings, and the prompts keep coming.

At `tool.check`, the event that decides a tool call's permission verdict, Claude Code's sec-default mod lets a person's plugin only tighten. The one exception is the plain prompt where no permission policy is set. A deny and every other ask, whoever answers it, hold over the user tier.

When a person's plugin rewrites the verdict without tightening it, the dispatch is run again past the user tier. That covers a more permissive decision, and also the same decision under another reason or with what it names changed. The rerun's verdict is the answer as the engine gave it, unless the chain's answer is the stricter.